**How to look up and raise your Claude API limits**

An organization that calls the Claude API works under rate limits (caps on requests and tokens per minute) and spend limits (a cap on monthly cost). These steps show where to read the current values and what to do when they are too low.

1. **Understand where the values come from.** Your organization was assigned a usage tier, the level that determines its limits, without any action on your part. Placement is automatic, and moving up to a higher tier over time is possible.
2. **Read the rate limits.** Open the Claude Console at `https://platform.claude.com/spending/rate-limits`. Compare what you see with the per-minute traffic your application expects.
3. **Read the spend limits.** These are on a separate Claude Console page, `https://platform.claude.com/spending/spend-limits`. Compare them with your projected monthly cost.
4. **Ask for more if either falls short.** Organizations can request higher limits. The Claude API documentation explains the procedure under the title "Requesting higher limits."

The two Console addresses share the `/spending/` path and differ only in the last segment, `rate-limits` or `spend-limits`, which makes them easy to confuse. Check both before filing a request, so that you know whether throughput, monthly cost or both need to grow.